**Q: As I understand it, the algorithmic-art skill has Claude hand back one thing, a web page it writes from a blank file. Correct?**

No, on both counts. The output format in the algorithmic-art skill, from the anthropics/skills GitHub repository, lists two deliverables. One is an Algorithmic Philosophy, written as markdown or text, which explains the generative aesthetic behind the piece. The other is a single self-contained HTML artifact holding the interactive generative art. That artifact is also not written from a blank file: the skill tells Claude to build it from the template `templates/viewer.html`, with the instruction "Start from the template file, not from scratch."